A patent-illustration shop feeds sketches into its agent's sandboxes, pulls finished drawings back out, and routes the sandboxes' outbound traffic through a gateway. Its build pipeline on Kubernetes pushes the main images for each release and nothing more.

Two images are missing from that pipeline, and self-hosted Claude Managed Agents needs both at every upgrade of such a setup.

The first is the egress gateway's image. The shop builds and pushes it with the same tag as the new release's other images.

The second is `cma-filesync`, required on Kubernetes when the Files API copies files in and out of sandboxes. It is built from the new release's archive and pushed. Skipping it has a hard consequence, because sandbox pods can't start without that image.

Both builds belong before the switch, while the old release is still serving the shop's illustrators.